**`terraform destroy`: six Managed Agents types it deletes**

`terraform destroy` deletes these Claude Managed Agents resources in the Anthropic Terraform provider:

| Type | Result |
| --- | --- |
| `anthropic_beta_environment` | Environment deleted |
| `anthropic_beta_vault` | Vault deleted |
| `anthropic_beta_vault_credential` | Credential deleted |
| `anthropic_beta_memory` | Document deleted |
| `anthropic_skill` | Skill and all versions deleted |
| `anthropic_beta_memory_store` | Store deleted, unless archived |

The `beta_` types call beta APIs. Deletion protection, which some resources have and which is on by default, turns the destroy into an error while it's on.